**Q: Can one Python call create my lead agent and its two helpers together in Claude Managed Agents?**

No. The helpers are referenced by ID, so they must exist before the lead does. Create the reviewer and the test writer first, then pass their IDs when you create the lead with the Python SDK:

```python
lead_agent = client.beta.agents.create(
    name="Engineering Lead",
    model="claude-opus-5-6",
    system="You coordinate engineering work. Delegate code review to the reviewer agent and test writing to the test agent.",
    tools=[{"type": "agent_toolset_20260401"}],
    multiagent={
        "type": "multiagent_20261001",
        "subagents": {
            "type": "enabled",
            "predefined_agents": [
                {"type": "agent", "id": reviewer_agent.id},
                {"type": "agent", "id": test_writer_agent.id},
            ],
        },
    },
)
```

Here `reviewer_agent` and `test_writer_agent` are the two agents created earlier. The lead can now delegate to both as subagents. The feature is in beta under the `managed-agents-2026-04-01` header, and on Amazon Bedrock the `multiagent` block accepts only the `coordinator` type, so this shape won't work there.